**Do rate limit reports need raw HTTP, like the old usage reports?**

*I remember having to curl the Admin API's usage and cost endpoints, so I assumed limits were the same.*

Rate limits are in the SDKs, unlike those legacy reports. In Python there is one list for the organization and another that takes a workspace ID:

```python
client.beta.organization.rate_limits.list()
client.beta.organization.workspaces.rate_limits.list("wrkspc_...")
```

Two optional filters narrow the output, `model` and `group_type`. To see a single model:

```python
client.beta.organization.rate_limits.list(model="claude-opus-5-6")
```

Both lists are paginated, so page through them like other list endpoints and don't assume that one response holds everything.